**Q: I planned to slip the status reminder in just ahead of the tool results so Claude reads it first. Is that how it's meant to work?**

**A:** Reverse it. In Anthropic's Python loop for quiet Claude agents, the reminder follows the user message holding the tool results. The reminder is a turn-scoped system message (beta `mid-conversation-system-clear-at-2026-08-21`), and it lasts only until the next user message. Earlier still comes the exit check: when `stop_reason` is anything but `"tool_use"`, the loop breaks, adding neither results nor a reminder. Below, `REMINDER` is the reminder text, `quiet_steps` counts silent steps and `reminders` counts reminders sent.

```python
messages.append({"role": "assistant", "content": response.content})
# ...build results from the tool_use blocks...
if response.stop_reason != "tool_use":
    break
messages.append({"role": "user", "content": results})
# ...update the counters...
if quiet_steps >= QUIET_LIMIT and reminders < MAX_REMINDERS:
    messages.append(
        {"role": "system", "content": REMINDER, "clear_at": "next_user_message"}
    )
```